When Anthropic has verified the identity of a plugin's developer, the Claude marketplace shows "Verified" as that plugin's developer tier. One listing that carries this label belongs to a plugin for rendering animated text cards as a finished MP4. It is made by MegaScenes and appears in the marketplace under the name Video Generator.